**`tasks/get` reports status, not input requests**

`tasks/get` tells a client what state a task is in under the persistent workflow of Model Context Protocol (MCP) proposal SEP-2322, created 2026-02-03. In that workflow the server stores state and interaction goes through the Tasks API. The `tasks/get` response leaves out the input requests, which are the server's requests for more information. After it shows the status `input_required`, the client calls `tasks/result` to retrieve them. SEP-2322 records the design as accepted, and the current MCP specification is the authority on requirements.